Noah, a site reliability engineer, wants a deployment checked every five minutes. His usual habit is to write a crontab line and a small script, and he expects to have to work out the cron syntax again.

In Claude Code he can skip that step by giving `/loop` an interval along with his prompt. `/loop` is the bundled skill that re-runs a prompt while the session stays open. Noah types:

```text
/loop 5m check if the deployment finished and tell me what happened
```

Claude takes the `5m` interval, converts it to a cron expression, and schedules the job. It then confirms the cadence and the job ID, so Noah can see that the schedule matches what he asked for and which job was created.